**Q: OK, I quizzed Claude on my own industry and took notes on what it got right and wrong. Now what do I do with that?**

Turn the notes into decisions. First identify which capability showed up most clearly and which limitation appeared, such as an invented source or stale information.

Next, ask yourself whether you would have caught that limitation if the topic weren't one you know well. You spotted it this time with expert knowledge on your side, and an unfamiliar subject would not give you that advantage.

Finally, name two tasks: one you'd feel fine handing to Claude or another AI assistant right now, and one you'd want to keep a closer eye on. Both choices then rest on your own observations of how the AI handled material you could verify.